**Choosing which Code Artifact to delete**

To tell the Claude Compliance API which Code Artifact to delete, a caller puts the Artifact's tagged ID, a `cart_`-prefixed string such as `cart_abc123`, at the end of the request path. The deletion can't be undone and includes every version, so the ID needs to be correct. In the Delete Code Artifact endpoint, `DELETE /v1/compliance/apps/code/artifacts/{artifact_id}`, that string is the only path parameter, and its name is `artifact_id`.